Effort is more than a thinking control on Claude Fable 5.2. The level also shapes the number of tool calls the model makes, the time a turn takes, and the tokens consumed, so tune it together with the prompt. One thing it barely moves is the length of the assistant's response. To get a shorter or longer reply from Claude Fable 5.2, or a different tone, change the prompt and not the effort level.